**Q: What is SuperLawyer?**

SuperLawyer is an AI legal assistant made by Law&Company, a South Korean company, and built on Anthropic's Claude Platform. Anthropic's customer case study on Law&Company describes it as South Korea's first AI legal assistant. Its purpose is to cut the time lawyers spend on legal research and document preparation while keeping accuracy high for sensitive legal work. The case study frames the problem this way: South Korean lawyers have to balance client meetings and court appearances against time-consuming documentation, and a single case can require hours of research and drafting, which limits how many clients a firm can serve.